The set of stop reasons in Anthropic's Go client library grew by one on 2026-07-23, with a value for the case where the model's context window is exceeded. Its exact spelling is `model_context_window_exceeded`. Anyone checking where that value first appeared in the Anthropic Go SDK should look to release 1.60.0.